Whatever an MCP server calls its tools, and however it describes them, carries over when the server is wrapped as custom tools for Claude Managed Agents (beta). Most schemas also arrive untouched. A name with a reserved prefix, an empty description, a schema containing `$ref`, or a tool list too long for the 256-entry `tools` array therefore needs manual work: rename, trim, or inline until the declaration fits the API. The code that preserves names and descriptions this way is the Anthropic SDK's set of client-side MCP helpers.